**We've been building on Claude's API for a while and want to move to Microsoft Foundry, but the model we rely on isn't on Azure yet. What are we supposed to pick?**

Choose the "hosted on Anthropic" option in Microsoft Foundry. Anthropic's changelog recommends it in two cases: when you need a Claude model that is not on Azure yet, which is your situation, and when you need the full set of API features. This option was previously the Foundry preview. The generally available offering hosted on Azure started with Claude Opus 4.8 and Claude Haiku 4.5 in the Messages API, with core capabilities such as prompt caching and extended thinking.